The architect of a maintenance-report writer for elevator service firms is drawing a diagram and needs one box labeled "where customers are registered." Traffic goes to Claude on Amazon Bedrock and Vertex AI today, Microsoft Foundry is under discussion, and the company has an organization on Claude Platform on AWS.

The registrations are user profiles: one `uprof_` ID per end customer, sent with its requests for attribution. None of the three clouds has the `/v1/user_profiles` endpoints. For Bedrock and Vertex AI traffic, the organization on Claude Platform on AWS can be that box, as an alternative to a Claude API organization. The AWS account and Google Cloud project get linked to it before any ID is sent.

Foundry changes the diagram: its profiles are created in a Claude API organization, and only deployments hosted on Anthropic qualify. On Bedrock, only some models and endpoints take the ID.